**Questions and answers about the NetSuite AI Companion plug-in**

*Which skill comes with NetSuite AI Companion?*

The plug-in includes a skill named `netsuite-ai-connector-instructions`.

*Can NetSuite AI Companion reach NetSuite data by itself?*

No. To access NetSuite data, the plug-in requires the NetSuite AI Connector Service.

*Who is the guidance meant for?*

It is meant for AI assistants that use NetSuite AI Connector. Guiding those assistants is the stated purpose of NetSuite AI Companion.

*Does the plug-in work with Claude?*

Yes. NetSuite AI Companion is described as compatible with Claude, and it has a listing in the Claude plugin marketplace.

*What does the plug-in guide an assistant on?*

Its marketplace listing names five subjects. Two concern how the assistant works and responds: choosing tools in the correct order, and formatting output. A third is domain knowledge about NetSuite. The fourth is the handling of multiple subsidiaries and of currency, and the fifth is safety guardrails for SuiteQL. In the listing's own words, the plug-in guides assistants "with the correct tool-selection order, output formatting, NetSuite domain knowledge, multi-subsidiary and currency handling, and SuiteQL safety guardrails."

*Is guidance on subsidiaries, currency or SuiteQL part of NetSuite AI Companion?*

According to the listing, yes. Multi-subsidiary and currency handling is one of the five named subjects, and SuiteQL safety guardrails are another.